**Structured outputs in place of a forced tool call**

Structured outputs is the Claude API feature to use when the response has to come in a fixed JSON shape. For that goal it replaces forced tool use, meaning a `tool_choice` of type `any` or `tool`. The request keeps `tool_choice` at `auto`, which works on all Claude models, including Claude Mythos 5.2 and Claude Sonnet 5.5, two of the models that return a 400 error for the forcing types.